# Two model generations, one set of structured outputs guides

Structured outputs on the Claude API cover JSON outputs and strict tool use (`strict: true` on a tool). Anthropic's guidance for them spans two generations. The earlier one consists of Claude Mythos Preview and every model with a version number of 5.5 or lower, for example Claude Haiku 5.5 and Claude Fable 5.2. The later one is everything after Claude 5.5. A developer on an earlier model needs to know which passages describe only the later generation.

Streaming is the largest case. The whole Streaming structured outputs page is later-only, as is the Streaming strict tool calls section of Strict tool use.

Failed tool calls come next. The section "When a call doesn't match" and the troubleshooting entry "A strict tool call is missing or cut off" describe later models, though each leaves something that an earlier model's developer should still follow.

Truncation is a partial case. Within the entry "The JSON is cut off", the later-only material is the notes on leaving room for twice the output, on output that the response doesn't return, and on stopping before the limit.

Three points inside the later-only material cross the boundary and hold for Claude Haiku 5.5, Claude Fable 5.2 and the other earlier models:

1. Run tools only at `tool_use`, as the missing-call troubleshooting entry advises.
2. Observe the warning in Strict tool use about when to run tool calls, which applies to all models.
3. Expect the 429 error described under Schema compilation, which also applies to all models.